A systems architect is documenting how a request travels from Claude to a clinical vocabulary server and back. He wants to know whether the piece in the middle remembers anything, so that he can describe it correctly. The SNOMED CT Terminology connector, which gives Claude access to the SNOMED CT clinical terminology, runs as a stateless proxy to the configured Snowstorm instance. A proxy passes requests along to the server behind it, which here is that Snowstorm instance. Stateless means the connector holds no query content or personal data between requests. That statement describes the connector itself, so in his document he marks the connector as a pass-through that keeps neither kind of data from one request to the next.